An x-ray, a pharmacy dispensing record and an audio recording of a counseling session can all be original trial records. So can participants' memory aids or evaluation checklists, readings recorded by automated instruments, memoranda, laboratory notes, hospital records, and clinical and office charts. Microfiches, photographic negatives, microfilm and magnetic media qualify, as do participant files held by the trial's pharmacy, laboratories and medico-technical departments. Copies or transcriptions count once certified after verification as accurate and complete. These are the examples of source data in Section 10.1.9.1 of the NIH/FDA protocol template in Anthropic's anthropics/healthcare repository, which says the list is not limited to them.